Lucas builds reports for a logistics firm and wants only the HubSpot deals that match certain conditions, ordered by closing date, without downloading every record.

HubSpot CRM search does this. The hubspot-api reference in Anthropic's claude-tag-plugins repository gives the endpoint and body, with `?` marking optional fields:

```
POST /crm/v3/objects/{type}/search
{filterGroups?, sorts?, query?, properties?, limit?, after?}
```

`limit` is at most 200. Sorting takes one `{propertyName, direction}`, so Lucas can order by `closedate` but cannot add a second sort.

Three constraints also apply to search: filter caps (5/6/18), a 10,000-result ceiling and an eventual-consistency caveat. Their details, along with the AND/OR semantics, are in the hubspot-api skill's `SKILL.md`, operation 6 (Search records). Lucas should read that before planning a report that could match more than 10,000 deals.